After adding a code-reviewing helper to the team's Claude Code plugin, an engineering manager gets a question from a new hire: does someone have to call it each time, or can it come into play without being asked? Both routes exist. The helper is an agent, which is a subagent definition stored as a Markdown file such as `code-reviewer.md` in the plugin's `agents/` directory. According to the plugin-structure skill in Anthropic's claude-plugins-official repository, users can invoke agents manually, or Claude Code selects them automatically based on task context. The new hire can therefore invoke the reviewer herself when she wants it, and Claude Code can also select it on its own according to the task she is working on.